Who can change what the agent is told to do? A lead engineer at a school-bus tracking company answers "only the two of us who edit the agent's configuration." The agent, however, works on a mounted GitHub repository with many committers.

In Claude Managed Agents (beta), skills found under a mounted repository's root `.claude/skills` directory are agent instructions, and the platform loads them at session start without a review step. That puts the repository inside the agent's trust boundary, meaning the set of inputs able to direct the agent. Anyone who can commit can add or alter a skill. The route might be a merged external pull request, a compromised dependency, or an ordinary contributor.

The accurate answer therefore includes everyone with a path to a commit. The engineer should mount only trusted repositories and review `.claude/skills` before mounting one that accepts outside contributions.